**What do I put in the request body when I set how a plugin gets installed in our Claude Enterprise org? Is it a true/false flag?**

It's a choice among four values rather than a boolean. The Set Plugin Installation Setting endpoint of the Plugins API (`POST /v1/organizations/plugins/{plugin_id}/installation_settings/{target}`) takes the body parameter `installation_preference`, which names the installation setting that the target is to hold for the Plugin. The allowed values are `required`, `auto_install`, `available` and `not_available`. A body that picks one looks like this:

```json
{
  "installation_preference": "auto_install"
}
```

The target itself, either `organization` or an RBAC Group's ID, is given in the path and not in the body.